A market-research app splits work among subagents. An approval dialog for one subagent's request stays on screen after that subagent has finished, because no result event for the call ever arrived.

In Claude Managed Agents (beta), when the server closes a subagent's tool call, the session stream can show only the status of the subagent's thread. The client has to infer the closure. The TypeScript reference loop (SDK 1.19.0 or later) removes entries from its `calls` map by `session_thread_id`:

```typescript
function dropThread(threadId: string) {
  for (const call of calls.values()) {
    if (call.session_thread_id === threadId) calls.delete(call.id);
  }
}

switch (event.type) {
  case "session.thread_status_idle":
    if (event.stop_reason.type !== "requires_action") dropThread(event.session_thread_id);
    break;
  case "session.thread_status_terminated":
    dropThread(event.session_thread_id);
    break;
}
```

A terminated thread always loses its calls. An idle thread keeps them only when its stop reason is `requires_action`.